**Q: What are the calls for submitting a batch of Claude requests, seeing which batches I have, and getting rid of one?**

The Claude Message Batches API has an endpoint for each:

```
POST   /v1/messages/batches
GET    /v1/messages/batches
DELETE /v1/messages/batches/{message_batch_id}
```

The `POST` call creates a Message Batch by sending a batch of Message creation requests. A `GET` on the same path lists all Message Batches within a Workspace, and the most recently created batches come first. The `DELETE` call takes the batch's ID in the path, as `{message_batch_id}`, and deletes that Message Batch.